**Prompt caching and the longest cached sequence in Claude conversations**

Prompt caching in the Claude Messages API does its own lookup for follow-up messages in a multi-turn conversation. When the final block of the final message is marked with `cache_control` on each turn, the system automatically finds the longest sequence of blocks that was previously cached and uses it. As a result, an ongoing conversation keeps its context while the same information is not processed repeatedly on each new request.